**The fix is deployed, but the error remains**

A help desk technician hears from a user that Claude still reports `Path is outside the workspace folders allowed by your administrator` in a local Claude Desktop Code session. The team had already added the plugin under `enabledPlugins` in the Claude Code managed settings that set `disableSideloadFlags`.

Two steps remain to check. First, if those settings don't register the plugin's marketplace yet, it has to be added under `extraKnownMarketplaces`. The `allowManagedHooksOnly` setting, which stops users' own hooks, isn't needed for this fix.

Second, after the settings reach the device, the user has to restart Claude Desktop and start a new session. If that first session still shows the message, the user should start another one.